**Q: Beta model lookup in the Anthropic TypeScript SDK. Which methods, which types?**

Two methods live under `client.beta.models`, where `client` is your SDK client:

```ts
client.beta.models.retrieve(modelID, { ...params }) // BetaModelInfo
client.beta.models.list({ ...params })              // BetaModelInfosPage
```

For a single model, `retrieve` takes the model's ID as its first argument, sends GET /v1/models/{model_id} and returns a `BetaModelInfo`. For the collection, `list` takes only a params object, sends GET /v1/models and returns a `BetaModelInfosPage`. Both belong to the SDK's beta namespace, which is why their types carry the `Beta` prefix. The non-beta counterparts, `client.models.retrieve` and `client.models.list`, use the same two paths and return `ModelInfo` and `ModelInfosPage`.